**Recording Kubernetes settings for a binder design run**

Context, namespace, image, GPU resource name, node selector and tolerations, storage class and a short run id: these are the site-specific values that a user writes down when binder design steps are to run as Kubernetes jobs from Claude Code. In Binder Gauntlet (anthropics/life-sciences), Route B keeps them in the user's `TOOLS.md`, under the heading "Where the GPU work runs", and `TOOLS.md.example` supplies matching lines.